Dispatch, the Claude Cowork feature that Anthropic's changelog reported as retired on December 11, 2026, has stopped working in two concrete ways. Users cannot send Dispatch messages anymore. In addition, any scheduled task that was created in Dispatch no longer runs on the user's computer.